**Branch rule or environment rule? Two `match` blocks compared**

A federation rule in Workload Identity Federation (WIF) decides which GitHub Actions runs may exchange their GitHub identity token for Claude API access. Two narrow shapes suit different jobs.

*Branch rule*, for several event types in one repository, limited to a protected branch:

```json
{
  "subject_prefix": "repo:your-org/your-repo:*",
  "audience": "https://api.anthropic.com",
  "claims": {
    "ref": "refs/heads/main",
    "repository_owner": "your-org"
  }
}
```

The prefix shuts out the organization's other repositories. The `ref` claim, which can name a release branch instead, shuts out pull-request runs and feature branches.

*Environment rule*, for deploy jobs:

```json
{
  "subject_prefix": "repo:your-org/your-repo:environment:production",
  "audience": "https://api.anthropic.com",
  "claims": { "repository_owner": "your-org" }
}
```

This one has a companion step in GitHub: gate the `production` environment with required reviewers.

Both blocks state `repository_owner` even though the prefix already contains the owner's name. The explicit claim is an added layer of defense against `sub` parsing edge cases.

To judge whether the chosen shape fits, look at the outcome of the exchange. An accepted run receives an `access_token` that begins `sk-ant-oat01-`, plus `expires_in`, a lifetime counted in seconds. A rejected run whose entry in the Claude Console's authentication history reads `match_subject_prefix` presented a `sub` claim in a format the rule didn't expect. No other GitHub Actions-side cause is more common, since `sub` ends in `ref:...`, `environment:...` or `pull_request` depending on the event. A run whose `sub` is `repo:your-org/your-repo:ref:refs/heads/main`, for instance, fails the environment rule's prefix.